A freelance architect who works for two firms sets up a building-code lookup assistant for the second one. Both firms happen to be customers of the same vendor. Approval fails with `user_profile_already_linked` and a description starting `This organization already has an active connection`, but the vendor's User profiles page shows none of the second firm's profiles as **Linked**.

Claude Platform OAuth's linked billing, which is in beta, allows each Claude organization one connection to an app at a time, a connection being the record tying it to one user profile. When none of this customer's profiles is linked, the person might have selected an organization that belongs to another of the developer's customers, here possibly the first firm.

The vendor sends the architect to approve again and asks them to check which organization they select on the approval page.